**Isn't everything a subagent does mirrored to the session stream? I figured one stream was the whole record in Claude Managed Agents.**

Only critical events are proxied there. The session-level stream of Claude Managed Agents (beta), known as the primary thread, gives a condensed view: subagents starting and finishing, plus blocking events like tool permission requests. It doesn't include a subagent's full activity.

When you want to follow one agent's reasoning and tool calls, go to the session thread that agent works in. You can either list the thread's past events or stream them, because every session thread has an event stream of its own:

```
/v1/sessions/{session_id}/threads/{thread_id}/stream
```

The thread's ID arrives as `session_thread_id` on the `session.thread_created` event.